Green dashboards convince a developer at a courier cooperative that the dispatch helper is healthy on its new certificate. They draft a message asking for the old signer to be cancelled, without having sent a real request through.

One check is missing. When you replace the certificate authority (CA) behind a server certificate you supplied for a Claude Enterprise MCP tunnel, a tool call through the tunnel sits between two steps: stopping the old certificate from being served, and revoking the old CA. Run it once every install serves the new certificate, not after the first one.

A passing test is what allows the revocation request to an Owner. Until then, leave the old CA in place, because revoking it fails requests immediately on any install that still uses it, until an Owner adds it again or you replace it.